**`PreToolUse` and `PermissionRequest` decisions**

`PreToolUse` and `PermissionRequest` hooks in Claude Code both decide inside `hookSpecificOutput`, with different fields. `PreToolUse` sets `permissionDecision` to allow, deny, ask, or defer, with `permissionDecisionReason`:

```json
{
  "hookSpecificOutput": {
    "hookEventName": "PreToolUse",
    "permissionDecision": "deny",
    "permissionDecisionReason": "Database writes are not allowed"
  }
}
```

`PermissionRequest` sets `decision.behavior`, which takes only allow or deny.